**What does a `PermissionDenied` hook get? TypeScript. I need the tool, the reason, and whether it was an MCP tool.**

All three are on `PermissionDeniedHookInput`, the input that the TypeScript Agent SDK passes when `hook_event_name` is `"PermissionDenied"`. The call is identified by `tool_name`, `tool_input` and `tool_use_id`, and `reason` is a string. For tools supplied by an MCP (Model Context Protocol) server, the optional `mcp_server` field, of type `McpServerProvenance`, is present. That field needs Agent SDK v0.3.274 or later, so on an earlier release its absence tells you nothing about where the tool came from.

```typescript
function logDenial(input: PermissionDeniedHookInput) {
  const fromMcp = input.mcp_server !== undefined;
  console.log(input.tool_name, input.tool_use_id, input.reason, fromMcp);
}
```